**Filling in `constraints/iam.managed.allowedPolicyMembers`**

`constraints/iam.managed.allowedPolicyMembers` holds a list of single accounts in a Google Cloud organization policy. When it applies to the project that hosts a bucket for Enterprise Frontier Safeguards (EFS, in beta) customer-owned storage, add every account that the setup requires, not a subset. Each address in the policy is written with `serviceAccount:` in front, as this entry for one of Anthropic's accounts shows:

```text
serviceAccount:anthropic-efs-ingest@anthropic-storage-us.iam.gserviceaccount.com
```